# How to Run the Claude in Office Bootstrap Reference Server Locally

The Python bootstrap example in Anthropic's anthropics/financial-services repository is a FastAPI server for the Claude in Office `/bootstrap` endpoint, which tells the add-in which skills and MCP servers an employee receives. It can be tried on one machine with a fake token in place of a real Entra ID token.

**1. Install the dependencies and set the tenant.** Local mode uses the value `dev-tenant`.

```bash
pip install -r requirements.txt
export TENANT_ID=dev-tenant
```

**2. Mint a token.** The script `mint_dev_token.py` takes an `--oid` flag and a `--group` flag. The values `alice` and `investment-banking` are the README's samples.

```bash
TOKEN=$(python mint_dev_token.py --oid alice --group investment-banking)
```

**3. Start the server in the background.**

```bash
DEV_JWKS_PATH=dev_jwks.json python app.py &
```

**4. Call the endpoint.** The request carries the token in an `Authorization` header and adds an `X-Claude-User-Agent` header.

```bash
curl -H "Authorization: Bearer $TOKEN" \
     -H "X-Claude-User-Agent: claude-word/1.0.0" \
     http://127.0.0.1:8080/bootstrap
```

The second header is one that the add-in normally sends. The server parses the Office host from it, which lets a rule be scoped to a single application with `"app"` set to `"word"`, `"excel"` or `"powerpoint"`.

**A warning about step 3.** Setting `DEV_JWKS_PATH` makes the server trust a self-issued signing key instead of Microsoft's. With the variable set, the server refuses to start unless it is bound to `127.0.0.1`. The example's README says never to set it in a deployed environment.